An IT administrator delivers Claude Code policy from two places, and both define AWS credential pairs for the sandbox. He expected developers to receive the entries from both, but after an update only one list took effect.

His organization uses `managedSourcesBehavior: "merge"`, which governs how settings from several managed sources come together. Claude Code 2.1.257 (September 1, 2026) changed how that mode treats two keys:

- `sandbox.credentials.awsPairs`
- `sandbox.ripgrep`

Instead of combining the sources' values, merge mode began taking each of these keys whole from the highest managed source that sets it. Values for the same key in lower sources are not added in. To get every pair he needs, the administrator puts the complete `sandbox.credentials.awsPairs` value in the highest managed source that sets it, and treats `sandbox.ripgrep` the same way.